Two awkward results face the maker of a Claude-based crossword clue writer. One prompt edit lowered the score on the train cases (those read while iterating) yet raised it on the test cases, with each case run only a few times. Separately, two rounds finished dead level.

The `/claude-api hillclimb` workflow has a rule for each. Train down with test up is treated as noise when rep counts, the number of runs per case, are low. The tempting test gain is not enough to keep the edit: he runs the eval a second time and retains the change only if the same pattern shows up again. For the tie, no extra deliberation is needed, because the later round is preferred.